By default, Claude Desktop on 3P presents its credential to an inference gateway in an `Authorization: Bearer` header, which corresponds to the value `bearer`. A gateway that expects an x-api-key header needs the value `x-api-key` instead. Configurations that still carry `"sso"` continue to function with no end date set, although that value is deprecated in favor of `inferenceCredentialKind: "interactive"`. All three values belong to `inferenceGatewayAuthScheme`, available since version 1.3036.0.